**Q: How does Claude Code match a `settings`-type marketplace in policy? I assumed the name alone identifies it in both lists.**

The name is enough for blocking but not for allowing. A `settings` marketplace source has three fields: `name`, `plugins`, and `owner`. It loads from `extraKnownMarketplaces`, and you write it by hand because `claude plugin marketplace add` never produces this type.

In `strictKnownMarketplaces`, the allowlist, a `settings` source allows an entry only when the `name` is the same and the `plugins` are identical. A marketplace with a matching name but a different plugin list isn't allowed by that entry. In `blockedMarketplaces`, the blocklist, a `settings` source blocks by the same `name`.